**Q: I copied everything from the Zoom Windows Meeting SDK's `bin` folder into my release, so I figured that covered every DLL the app needs. Testers still get "Missing DLL" errors. Isn't `bin` supposed to be enough?**

It covers the SDK's own files, but not the whole deployment. The Zoom plugin's deployment guide (Anthropic's knowledge-work-plugins repository, based on Zoom Windows Meeting SDK v6.7.2.26830) attributes "Missing DLL" errors to the Microsoft Visual C++ (VC++) runtime libraries not being included. The fix is to copy all required runtime DLLs to the app directory. The required set differs for x64, x86 and ARM64; `msvcp140.dll`, `vcruntime140.dll` and `concrt140.dll` appear in all three lists, while `vcruntime140_1.dll` is listed only for x64.